**`.get()` and optional chaining in Claude Code rate limit status lines**

Python's `.get()` with a `{}` default and optional chaining (`?.`) in Node.js let a Claude Code status line script read `rate_limits` safely. The object arrives in the stdin JSON only after the first API response, for claude.ai Pro, Max, and Ultra subscribers or behind a Claude apps gateway with spend limits. Each lookup is followed by a check. Python:

```python
rate = data.get('rate_limits', {})
five_h = rate.get('five_hour', {}).get('used_percentage')
if five_h is not None:
    parts.append(f"5h: {five_h:.0f}%")
```

Node.js:

```javascript
const fiveH = data.rate_limits?.five_hour?.used_percentage;
if (fiveH != null) parts.push(`5h: ${Math.round(fiveH)}%`);
```